**Covering many engineering groups with one mapping**

To grant the same permissions to every group whose name starts with `eng-`, a self-hosted Claude Managed Agents server accepts a pattern:

```yaml
- group: "eng-*"
  role: developer
```

Administrators should be matched by an exact name, as in `group: cma-admins` with `role: admin`. Both items go in the `roles` list of the identity provider's issuer entry. Check your provider before copying either one. Google, GitHub Actions, and similar providers use a single issuer URL for all their customers, so people outside your organization can obtain tokens for your audience, and these mappings aren't safe there.